If a chat or task shows up on a new device without its attached files or output files, the version that made the export is worth checking. Some releases of Claude Desktop on third-party (3P) can omit such files from the zip, and the way to get them is a new export from the old device after it has been updated. The affected releases are those earlier than 6.6395.0.